The signing key of a self-hosted Claude Managed Agents server signs workload authorization grants (beta), the short-lived JWTs that identify an agent and are traded for OAuth access tokens. Whoever holds that key can sign as any agent. A leaked key keeps working until every authorization server drops it.